**Q: I'm back at university after ten years away, juggling four courses, and I keep losing track of deadlines. Can Studytote in Claude just tell me what's coming up?**

That is the job of the whats-due skill in the Studytote plugin for Claude. It shows a student what homework, assignments, quizzes and exams are due soon across all their courses, so your four courses would be covered together. It also shows what to start first. The skill is meant for requests such as "what's due" or "what homework do I have", so a plain question in those words is the kind of request it was written for. Studytote's listing says the plugin is for university and adult learners aged 18+.